Replacing one request header on a Claude API telemetry destination (an OpenTelemetry export target) leaves the unmentioned headers as they were. Send a string under the header's name to set or replace it, or `null` to remove it; letter case in the name doesn't matter for matching. Setting a value also requires `endpoint_url` in that request, even when it simply repeats the current URL. This merge by name is how the `headers` parameter of the beta endpoint `POST /v1/organizations/telemetry_destinations/{destination_id}` works.